**Intended users of the `employment-legal` plugin**

Anthropic's `employment-legal` plugin, in the anthropics/claude-for-legal repository, names three roles as its audience. Employment counsel use it mainly for termination review, policy drafting and wage/hour analysis. HR business partners use it for hiring review, handbook questions and first-line wage/hour Q&A. The GC (general counsel) is the escalation recipient for high-risk terminations and for RIFs (reductions in force).